The **Admin** tab is a part of a Slack channel's Claude Tag Configure page that Owners and Claude Tag admins see in addition to the other tabs. Its **Channel settings** card holds some of the channel scope's settings from admin settings, not the complete set. A Claude Tag admin is a member whose custom role includes the **Claude Tag Admin** permission, which exists on the Enterprise plan. The Configure page itself opens on claude.ai from the **Configure** link in any Claude reply.